**Anthropic PHP SDK 0.43.0: Files API, Skills API and toolsets**

Version 0.43.0 of the Anthropic PHP SDK (`anthropics/anthropic-sdk-php`) was released on 2026-08-20. It marked two APIs as generally available (GA): the Files API and the Skills API. The release also introduced two toolsets, one for computer use and one for browser use. For Claude Managed Agents, 0.43.0 added tool configuration for Managed Agents toolsets.